A language school's developer watches for cost-code edits on Claude Enterprise cloud sessions and updates a spending sheet. It works, except for one teacher's session that began as a chat. She changed its code, and the watcher saw nothing.

The watcher reads only `ccr_session_tags_updated` from the Compliance API Activity Feed. That activity is the usual record of a tag change on a remote session, meaning one returned by `GET /v1/compliance/apps/sessions/remote`. There is an exception: when a chat continues in a session, a tag change on that session is recorded as `claude_chat_tags_updated` instead.

The fix is to handle both activity names:

* `ccr_session_tags_updated` for tag changes on remote sessions generally.
* `claude_chat_tags_updated` for sessions that a chat continues in.

Falling back on `updated_at` polling won't close the gap, because it can miss tag changes. Tags are available only to eligible Claude Enterprise organizations.